**Making the Claude Code self-hosted orchestrator trust a TLS-inspecting proxy**

A `/healthz` body with `connected` set to `true` confirms that the orchestrator of a Claude Code self-hosted environment (public beta, Team and Enterprise plans) now trusts your TLS-inspecting proxy. Before the fix, its log keeps showing lines that can end `poll failed: self signed certificate in certificate chain — retrying in 1s`. Both the orchestrator and the runners launched by its `spawn-runner` hook need the path to a PEM file holding the proxy's root CA. In each environment, that path goes in `NODE_EXTRA_CA_CERTS`.